A removals company's quoting agent, powered by Claude, stores each customer's furniture list and calls a distance calculator to price the trip. Its developer has opened the database by hand, seen some rows, and taken that as proof that everything is connected.

The `/claude-api hillclimb` workflow for tuning an app against a fixed eval asks for a more direct test before any score is trusted, and two concrete probes fit this agent. For the stored list, the developer writes a value such as "one upright piano" and reads it back through the same path the eval uses. Viewing rows by another route does not show that the eval's own path works. For the calculator, the developer inspects the agent's tool list and confirms that the tool actually appears there. Each probe is a one-off run before round 1, and it separates a connection fault from a limit of the model.